A developer at a small tutoring company wants spoken lessons in her browser-based video rooms to show up as text on screen, and before writing any code she asks Claude what has to be in place first. Claude can draw on the Zoom plugin, a partner-built Claude plugin kept in the GitHub repository anthropics/knowledge-work-plugins. Its video-sdk skill includes a guide to implementing live transcription in the Zoom Video SDK for Web.

That guide names two prerequisites. Live transcription must be enabled on the Zoom account, and the session must have the live transcription feature available. One condition concerns the account and the other concerns the session, so she checks both before building the caption feature into her tutoring app.